# Review questions: Anthropic Go SDK releases of April to July 2026

These questions test which release of the Anthropic Go SDK (anthropic-sdk-go) introduced which capability.

**What did version 1.38.0 change for error handling and output parsing?**
Released 2026-04-23, it gave API errors a `Type()` method for telling one kind of error from another, and it supported structured outputs through `Schema any` with auto-parse.

**Which release brought Workload Identity Federation?**
Version 1.39.0 on 2026-05-04. Interactive OAuth and auth profiles came with it, as did a default HTTP client with a timeout and the ability to set headers via the environment.

**Could 1.39.0 target a workspace during OIDC federation token exchange?**
That option was added by 1.40.0, published on 2026-05-05.

**What was in version 1.41.0?**
On 2026-05-06 it added MCP (Model Context Protocol) tool helpers and, for Claude Managed Agents, multiagents, outcomes, webhooks and vault validation.

**Did MCP Tunnels ship with those helpers?**
No. MCP Tunnels support came more than two months later, in 1.58.0 (2026-07-16).

**When did the client for Claude Platform on AWS appear?**
The AWS client was new in 1.42.0 (2026-05-11). It should not be confused with the Bedrock change in 1.36.0 (2026-04-14), which made the Mantle client use the auth header.

**Which release added the Vertex EU region?**
Version 1.35.0, dated 2026-04-10.

**Which releases let Managed Agents run in self-hosted sandboxes and use deployments?**
Self-hosted sandboxes, with sandbox helpers, were added in 1.44.0 (2026-05-19). Deployments and environment variable credentials were added in 1.50.0 (2026-06-09).